The Claude Team plan for scientists has an inactivity rule. If a group has no activity for 90 days, Anthropic may return it to standard Team pricing, which ends the promotional rate offered to verified research groups. Anthropic's stated reason is that the promotional seats should go to active researchers. The group's admin is emailed before the change is made.